**Where the Pitch Agent plugin defines its deck review format**

Checking a presentation produces a list of problems that need a consistent layout and a ranking by seriousness. In Anthropic's anthropics/financial-services repository on GitHub, one file covers both needs for the Pitch Agent plugin. It supplies a Markdown template called the "Deck Check Report" and a three-level scale for rating how severe each issue is. That file belongs to the plugin's ib-check-deck skill and is named `references/report-format.md`.